**Why streamed tool input can arrive truncated or invalid**

A client streaming from the Claude API joins a tool call's `partial_json` fragments and finds that the text ends partway through a parameter, or is not valid JSON. The first case comes from hitting `max_tokens`, the second from malformed model output. By default the API holds each parameter and validates it before emitting anything. The tool flag that removes this buffering, along with validation and coercion, is `eager_input_streaming: true`. One exception applies: Claude Opus 5.6 and Claude Sonnet 5.6 keep checking tools that are also marked `strict: true`.